A solo general counsel reviewing how diligence findings become closing items wants to know the minimum each finding must contain. The closing-checklist skill in the corporate-legal plugin of Anthropic's claude-for-legal repository defines a handoff schema, the format in which upstream skills pass along pre-closing actions. Five fields are required:

```yaml
handoff:
  # Required fields
  item: "[Counterparty or action, one line]"
  category: "[Third-party consents | Shareholder / board action | Regulatory filing | Release / termination | Escrow / holdback | Closing deliverable]"
  source: "[Contract name / statutory section / VDR path + Bates]"
  blocking: true  # unless the agreement has a materiality qualifier
  severity: "[🔴 / 🟠 / 🟡 / 🟢 — carried from upstream, see severity-floor rule in CLAUDE.md]"
```

An item is blocking unless the agreement has a materiality qualifier. Severity is carried from the upstream skill under the severity-floor rule in CLAUDE.md. The `category` is one of the six shown, from third-party consents through closing deliverable.